# How TRES Finance's transaction reports build on one another

The official TRES Finance plugin for Claude Code covers blockchain accounting workflows, ledger management and transaction analysis. One of its skills, tres-report-advisor, recommends the right TRES report, and its report catalog presents itself as a complete reference for all 18 TRES Finance reports. Each entry gives the API type, Excel tabs, key columns, primary use cases and related reports. Three of the transaction reports form layers.

**First layer: Transaction Ledger.** Its API type is `BASIC_RAW_TRANSACTIONS` and it has one tab, raw_data. The catalog calls it the lightest and fastest transaction export, and any UI filters applied before export are respected. The key columns are Timestamp, Sender Address, Receiver Address, Token Amount, Fiat Value, Classification, Chain, TX Hash, Wallet Name, Sub Type and Is Internal. It serves daily transaction monitoring, sharing data with external parties, feeding downstream systems and filtered ledger exports.

**Second layer: Realized Gains & Losses.** Every ledger column remains, joined by Cost Basis ($), Realized Gain ($), COGS ($), Running Balance (T), Running Balance ($), Inventory Method and ERP Account columns. COGS is cost of goods sold, and ERP is enterprise resource planning. The report supports tax filing, capital gains reconciliation, cost basis audits that verify COGS per method, ERP pre-checks and lot-level analysis.

**Third layer: Cost Breakdown Raw Transactions.** Under API type `COST_BREAKDOWN_RAW_TRANSACTIONS`, a single raw_data tab keeps everything from Realized Gains & Losses and adds five columns: COGS Lot Date, COGS Lot Price, COGS Lot Quantity, COGS Lot Wallet and COGS Lot TX Hash. The catalog ranks it as the deepest transaction export.